**Q: Why won't the invention-intake skill just tell me my invention is patentable?**

It instructs Claude never to say that. One guardrail of the invention-intake skill, in the ip-legal plugin of Anthropic's claude-for-legal repository, reads: Never say "patentable." The closest wording Claude may use is "passes the initial screen, warrants further investigation." The skill's reason is that patentability is a conclusion a registered practitioner reaches after a prior-art search and claim construction. The skill itself is a first-pass screen by a non-specialist and does not perform a prior-art search, so a registered patent attorney or agent makes that determination.